Interrupting Claude from a Python program is possible with only one of the Python Agent SDK's two interfaces, the `ClaudeSDKClient` class. The `query()` function has no interrupt support. Other capabilities are shared: a program can stream its input, register hooks, or supply custom tools whether it calls `query()` or uses `ClaudeSDKClient` to interact with Claude Code.